**LoadError on `require "anthropic"` on a fresh laptop**

*A coworker sent me a Ruby script that calls the Claude API. It dies on line one. I assume I'm missing a dependency, but what is it called?*

The script uses the Anthropic Ruby SDK, which supports the Claude API and ships as a gem named `anthropic`. Install it from your shell:

```bash
gem install anthropic
```

The gem name and the require name match, so the first line of the script will then load the library, and you can build a client right after it:

```ruby
require "anthropic"

client = Anthropic::Client.new
```

That `client` object is what the rest of the script uses to send requests to Claude.